The only recent picture a warehouse supervisor has of himself was taken at work, with shelving and boxes behind him and far too much of his jacket in the frame. He needs something with an empty backdrop and the right proportions for an identity document, and he does not want to measure and trim it by hand.

Those adjustments are what the Passport & ID Photo plugin in the Claude marketplace makes to a photo from a MegaScenes library. The background becomes plain, in one of two colours: white or light grey. The image is cropped and sized to the passport or ID format chosen, and it is produced at 300 dpi (dots per inch, the measure of print resolution). The supervisor's cluttered snapshot would come out with a plain backdrop, at the dimensions of his format, with the face not retouched.